A verified K-12 teacher in a US school system can get four things from Anthropic at no charge: premium Claude features, Skills built for teaching workflows, connectors to evidence-based curriculum (Learning Commons included), and Anthropic's stated commitment that "Models are never trained on your conversations." Together these make up the plan for individual US K-12 teachers within Claude for Teachers.